Before rolling a security scanner out to her team's machines, an IT administrator named Farah wants a plain list of what it reports back to its maker and a way to switch that off.

The Claude Security plugin for Claude Code reports usage counts through Claude Code's built-in telemetry. The counts cover scans started and finished, findings by severity, patches drafted, which step failed when one does, and how often a scan is suggested after a push. It also reports its Python minor version.

Turning this off is done with Claude Code's own settings. Any one of these stops the counts being sent to Anthropic:

```
DISABLE_TELEMETRY=1
DO_NOT_TRACK=1
CLAUDE_CODE_DISABLE_NONESSENTIAL_TRAFFIC=1
```

Farah needs to set only one of the three.